Personalizing a weekly update for each Anthropic sales rep required Claude to combine marketing data with information about that rep. Adam Ward had Claude pull the rep's territory from the CRM, the system holding account records, along with relevant account updates communicated in Slack. On the marketing side he started simple, with events and webinars. Claude was connected via MCP to BigQuery, which his team treats as its source of truth for data from HubSpot, Clay, and Salesforce.